**S3 Versus Google Cloud Storage in the Zoom Plugin's Upload Examples**

The Recording Download Pipeline in the partner-built Zoom plugin for Claude (anthropics/knowledge-work-plugins) gives two JavaScript examples for storing Zoom cloud recordings, one for Amazon S3 and one for Google Cloud Storage (GCS).

**What they share.** Both begin with an axios GET request to the recording file's `download_url`, carrying an `Authorization: Bearer ${accessToken}` header and `responseType: 'stream'`, so the data arrives as a stream. The file object also supplies `file_type`, `file_extension` and `recording_start`. Both clean the meeting topic in the same way and use the same path pattern:

```javascript
const safeTopic = topic.replace(/[^a-zA-Z0-9]/g, '_').substring(0, 50);
const filePath = `recordings/${meetingUuid}/${safeTopic}_${file.file_type}.${file.file_extension}`;
```

**Where they differ.**

| | S3 | GCS |
|---|---|---|
| Libraries | `S3Client` from `@aws-sdk/client-s3`, `Upload` from `@aws-sdk/lib-storage` | `@google-cloud/storage` |
| Writing the data | The download stream goes to an `Upload` | The stream is piped into `bucket.file(filePath).createWriteStream()` |
| Large files | Multipart upload | `resumable: true`, marked as important for large files |
| Completion | `await upload.done()` | Resolves with the `gs://` path on `finish`, rejects on `error` |

The S3 example also sets `ContentType` from the file extension and attaches three metadata keys to the object: `meeting-uuid`, `file-type` and `recording-start`. The GCS completion logic looks like this, where `writeStream` is the stream returned by `createWriteStream()`:

```javascript
response.data.pipe(writeStream)
  .on('finish', () => resolve(`gs://your-recordings-bucket/${filePath}`))
  .on('error', reject);
```